The LEARNINGS.md checklist for new forks of Anthropic's archived riv2025-long-horizon-coding-agent-demo has four items to complete before deploying infrastructure to a new AWS account or GitHub repository. Run `unset AWS_REGION`, or verify that the variable holds the target region. Delete `infrastructure/package-lock.json` and regenerate it with `npm install`. Bootstrap CDK, substituting the AWS account number and target region for the placeholders:

```bash
cdk bootstrap aws://<ACCOUNT_ID>/<REGION>
```

Finally, set `AGENT_RUNTIME_ID`, `EXECUTION_ROLE_ARN`, `VPC_ID` and `GITHUB_REPO` in the Makefile or in a `Makefile.local` file.